**Thinking blocks: summaries, signatures, streaming and return**

A thinking block is a part of a Claude API response that comes from the thinking feature. Summaries and signatures are both associated with these blocks. Thinking blocks can be streamed, and an application can also send them back to the API in later requests. Handling them on Claude Platform therefore involves both directions, receiving blocks from the API and returning blocks to it.